`ANTHROPIC_API_KEY` is the environment variable that holds the Claude API key for anyone following Anthropic's customer support chatbot guide on Claude Platform. The key is one of two prerequisites, and the other is Python 3.10 or later. Three Python packages are also required, and a single command installs them:

```bash
pip install anthropic streamlit python-dotenv
```